# True or false: beta system messages and cache markers on the Claude API

A mid-conversation system message is a `{"role": "system", ...}` entry inside `messages`. Judge each statement, then read the answer.

**1. One beta covers both one-turn reminders and effort changes.**
False. `mid-conversation-system-clear-at-2026-08-21` adds `clear_at: "next_user_message"`, which makes a reminder last one turn, on the same models and platforms as mid-conversation system messages. `mid-conversation-output-config-2026-07-01` adds per-message effort through `output_config`.

**2. Every model with mid-conversation system messages also has per-message effort.**
False. Claude Opus 4.8 accepts the system messages but is absent from the effort list. That list has ten entries: Claude Sonnet 5.5 and 5.6, Claude Opus 5, 5.5 and 5.6, Claude Mythos 5.1 and 5.2, Claude Fable 5.1 and 5.2, and Claude Haiku 5.5 with thinking on. The platform must support the beta too.

**3. A system message with `content: []` and `output_config: {effort: ...}` can always sit anywhere.**
False. The exemption from the placement rules holds while the message stands alone. Adjacent to a system message that has content, the pair must obey the rules, which include following a `user` message (or an `assistant` message ending in server-tool use) and never being `messages[0]`.

**4. A `clear_at` reminder rejects `cache_control`.**
True. The request fails with a 400. The breakpoint, meaning the `cache_control` marker, goes on the user turn that precedes the reminder.

**5. An unnecessary `cache_control` marker is harmless.**
False. When the first 1K tokens of a prompt differ on each request, no prefix can be reused. The application pays the cache-write premium and gets zero reads, so the marker should be omitted.